`close-management` is a skill in the Finance plugin for Claude that manages the month-end close process. It does so with task sequencing, dependencies and status tracking. According to the plugin's marketplace listing, the skill is meant for use when planning the close calendar, when tracking progress on the close, or when identifying blockers.